`client := anthropic.NewClient()` contains no key, yet it yields a Claude API client with credentials, because the Go SDK resolves them from the environment when the function gets no arguments. Any one of three sources can provide them: `ANTHROPIC_API_KEY`, `ANTHROPIC_AUTH_TOKEN`, or a profile from `ant auth login`. This default is the preferred form for local development.

```go
client := anthropic.NewClient()
```